Reusing a Claude workspace key to look up rate limits from code won't succeed, and neither will any other key confined to one workspace. The replacement can be a Console Admin API key or an access token with the `org:admin` scope. An organization-scoped personal key or service account key is also accepted, acting with whatever permissions its user or service account holds. These conditions exist because the Rate Limits API is a set of Admin API endpoints.